`scores` and `rep` are fields of `RepResult`, the record of one repetition of an eval example in hillclimb state schema v2 (claude-api skill).

```ts
rep?:   number,                    // 0-based; default = array index
scores: { [metric_id]: number },
```

`scores` maps each metric id to a number. `rep` identifies the repetition, counting from 0. When `rep` is omitted, its value defaults to the entry's index in the array of results.